While reviewing the requirements file of a live-chat moderation bot, a developer finds `httpx-aiohttp` listed from the days when the bot ran on the `anthropic` Python SDK 0.x. The bot is now moving to 1.x, and the question is whether that line should be carried forward.

It should be dropped. In 1.x the SDK's HTTP layer moved from `httpx` to the maintained fork `httpx2`, and removing `httpx-aiohttp` is one of the steps in that part of the upgrade. The developer deletes the entry from the manifest, regenerates the lockfile if the project keeps one, and removes the installed copy:

```bash
pip uninstall httpx-aiohttp
```

When the upgrade is prepared somewhere that the environment cannot be changed, the uninstall command belongs in the handover notes next to the install or lock command, so that whoever finishes the job runs both.